**Our Python script throws on any Security posture `status` it hasn't seen. Surely the Compliance API's list is fixed?**

It isn't: new values can be added, so don't raise on them. Each control has a `status`, the reason for its result, and every `status` corresponds to exactly one `rating`: `passed`, `failed`, `not_attested` or `descriptive`. When a `status` is unfamiliar, count the control by its `rating`. When the `rating` itself is unfamiliar, treat the control as not Passed.

```python
# control is one entry of the response's "controls" array
def is_passed(control):
    return control["rating"] == "passed"
```

This check handles both cases, since an unrecognized `rating` returns `False` and `status` is never consulted.